**Q: Zoom Video SDK, Windows, C++. Which calls join a session, leave it, fetch it and check whether I'm in one?**

All four are methods on `IZoomVideoSDK`, the SDK's main interface. The Zoom plugin's Windows API reference in anthropics/knowledge-work-plugins declares them this way:

```cpp
virtual IZoomVideoSDKSession* joinSession(ZoomVideoSDKSessionContext& params) = 0;
virtual ZoomVideoSDKErrors leaveSession(bool end) = 0;
virtual IZoomVideoSDKSession* getSessionInfo() = 0;
virtual bool isInSession() = 0;
```

The return types differ. `joinSession` and `getSessionInfo` each give you an `IZoomVideoSDKSession*`, the session object. `leaveSession`, which leaves or ends the session and takes a boolean named `end`, returns a `ZoomVideoSDKErrors` code. `isInSession` returns a plain `bool`. The `ZoomVideoSDKSessionContext` passed to `joinSession` requires `sessionName`, `userName` and a JWT `token`.